A sales enablement lead has trained her reps on a set method for running deals, and she has no practical way to check whether they follow it on real calls. Part of the team uses a standard framework, while another group works from one the company wrote itself.

tl;dv, a meeting intelligence platform, built a feature for this problem using Claude: an automated sales playbook monitoring system. It analyzes sales calls against a methodology, which can be either a defined one, such as MEDDIC, or a custom one. Support for both kinds matches the two situations on her team. The Claude case study on tl;dv calls the system a first of its kind and presents it as an example of the innovative Claude-powered features that tl;dv became able to create.